For Claude to act more like a domain specialist, Anthropic's advice from April 22, 2026 has two parts: get the tools through one mechanism, and give Claude the knowledge to orchestrate workflows end to end through another. The tools arrive via the Model Context Protocol (MCP), which connects agents to external systems. The workflow knowledge arrives as skills. Anthropic credits the specialist-like result to the combination of MCP servers and skills.